**REST API access to memory store files**

The REST API of Claude Managed Agents gives your application full read and write access to the files in a memory store, the same files that Claude reads and writes from inside a session. A memory store is a named container for text files that persist across sessions. With this access an application can seed a store with facts it already knows, audit what the agent has written, or export the whole contents to its own systems. Memory stores belong to the Claude Managed Agents public beta, and the API may change before general availability.